**Q: Claude Code is asking whether to turn on the mods Claude writes in this session. If I pick "Not now", they stay off until I say otherwise, right?**

No. With **Not now**, the mods load without asking the next time that session starts. To keep a mod from loading when you resume, delete its directory.

The other answer, **Turn them on**, enables hot reloading. The mods load when the current turn ends, and they reload after every turn that changes their code. That answer lasts for the whole session, including after you resume it. Mods, which are plugins whose code runs on Claude Code events, need v2.1.287 or later to create.